"It passes every prompt I tuned it on, so why write more?" asks Mei, a lab technician who maintains a skill for processing instrument exports. Her colleague doubts that the good scores will hold once other people phrase requests in their own way.

The doubt has a name: overfitting, where an Agent Skill's `description` works for specific phrasings but fails on new ones. Mei's train queries guided her edits, and her validation queries determined which version she picked, so both took part in the optimization. Fresh queries never did, and that is why they give an honest check on whether the description generalizes. After updating `SKILL.md`, Mei writes 5-10 new prompts, some that should trigger the skill and some that should not, and runs them through her trigger eval script.